Anthropic's `/review-contract` skill, part of the legal plugin, includes two specific reference points in its data protection checklist. It gives 72 hours as the data breach notification timeline for GDPR. For cross-border data transfers, it names three mechanisms: SCCs (standard contractual clauses), adequacy decisions and binding corporate rules. The skill supports legal workflows without providing legal advice, so qualified legal professionals should review its analysis.